A business development rep has written a 380-character note to a prospect on LinkedIn and assumes it is fine because it fits under the limit he has heard about. The formats guide of the Common Room plugin's compose-outreach skill sets a tighter cap: a LinkedIn message has a maximum of 300 characters. The guide says the platform limit is 400 characters and explains that it targets 300 to prevent overruns. By that rule, his note needs to lose at least 80 characters even though it sits below 400. What remains should be a personal acknowledgment of what he noticed about the prospect, one brief sentence on why he reached out, and a soft invitation to connect or respond.